**`{"cache_miss_reason": null}` means my prompt matched, right?**

*I've been logging that value as "no change" in my Claude API cache diagnostics dashboard.*

That label is wrong. Cache diagnostics compares a request with the one named in `diagnostics.previous_message_id`, and a `diagnostics` object holding a null `cache_miss_reason` tells you the comparison was still running at the moment the response was serialized. This can happen when the response starts very quickly.

The value says nothing about whether your prompt changed, so record it as inconclusive and check the next turn's result. The outcome you had in mind, where nothing diverged before the last breakpoint, appears as the entire `diagnostics` field being `null` on a request that supplied a real previous `id`.